**The two instruction fields belong to the account**

`cowork_global_instructions` (Cowork's **Global instructions**) and `conversation_preferences` (**Instructions for Claude** in claude.ai) are settings of a person's account rather than of an organization. The Claude Compliance API exposes them through `GET /v1/compliance/organizations/{org_uuid}/user_preferences`, a beta endpoint limited to Claude Enterprise organizations. The path names one organization, but the values are not specific to it. Whichever of a member's Claude Enterprise organizations goes into `{org_uuid}`, the endpoint gives back the same text for that member.